**What a host remembers about each skill**

To describe a skill and later find it again, a host application needs to know what the skill is called, what it is for, and where it lives. The first two come from the `name` and `description` values in `frontmatter`. Location depends on the kind of skill: a local directory when it sits on disk, or the server identity and `SKILL.md` resource URI when a Model Context Protocol (MCP) server provides it. Together these make up a skill registry entry in the illustrative host design of SEP-2640, the MCP Skills Extension created 2026-04-23.